# The Zoom Plugin's Preflight Runbook for Web Component View

Anthropic's knowledge-work-plugins repository on GitHub contains a Zoom plugin, in the directory `partner-built/zoom-plugin`, for planning, building and debugging Zoom integrations with Claude. Among its files is the "Meeting SDK Web Component View 5-Minute Preflight Runbook", a short set of checks meant to be used before deep debugging begins.

The runbook describes its own standing modestly. It is an operational convention that is recommended, and it is not a required skill file. The entrypoint of the skill is `SKILL.md`.

## How the runbook is organized

Eight numbered parts make up the document. The first five are confirmations: the integration surface, the required credentials, the lifecycle order, event and state handling, and cleanup together with upgrade posture. The last three are quick probes, a fast decision tree that maps symptoms to causes, and source checkpoints, which list official Zoom docs and raw docs paths.

## Where it starts

The opening check asks what kind of integration is actually being built. The developer confirms that it is a Meeting SDK embed path for Web Component View, and not only a REST `join_url`. The same check notes that wrapper platforms, which the runbook lists as Web, React Native and Electron, require extra runtime and bridge checks.

## A standing warning about names

Zoom SDK and API names can drift by version, according to the runbook. For that reason it tells developers to validate current names against the docs or raw docs before release. The checkpoints at the end give the places to look, including `https://developers.zoom.us/docs/meeting-sdk/web/` and the path `raw-docs/developers.zoom.us/docs/meeting-sdk/web/component-view/`.